**Q: A coworker said Claude Code can generate a store agent for our stack from the Claude for commerce repo. How does it know the design, and how do I set it up?**

Your coworker means the Claude Code plugin that comes with Claude for commerce, the open-source blueprint for shopping and merchant agents. The plugin learns the design from your clone of the repository, which it reads as its reference. From that reference it builds a commerce agent against your own systems, in place of the fictional data behind the example storefronts and merchant portals.

For setup, clone github.com/anthropics/commerce-agents and follow the installation instructions in the README. Note that the blueprint is a reference implementation meant to be forked and adapted. It is not a supported product or a hosted service.